A shipping-logistics startup is comparing clouds for its freight-quote assistant and wants the cheaper refusal retry wherever it lands. In its design, one component makes the first Claude call and a separate worker, running under different credentials, handles retries.

The feature is fallback credit, where a refusal returns a token that a retry on another model redeems. It is in beta (`fallback-credit-2026-07-01`) on every platform that supports it:

- Claude API
- Claude Platform on AWS
- Amazon Bedrock
- Amazon Bedrock (bedrock-runtime)
- Microsoft Foundry
- Claude Models on Google Cloud (Anthropic managed)
- Claude Models on Google Cloud (Google managed)

The worker design needs attention on some of them. Amazon Bedrock and Claude Models on Google Cloud (Google managed) have no workspaces, and the token is bound to your caller identity there. On those platforms, send the retry under the same identity that made the refused request.